**Will a large dataset fit when Claude analyzes it?**

Before asking Claude to load a big table with pandas, compare the job against what the sandbox offers. Files have 5 GiB of workspace storage to occupy, running code has 5 GiB of RAM, and the work runs on a single CPU. Those are the resource limits of the container used by the code execution tool in the Claude API.